# Shortlisting a Model for a Data-Analysis Assistant

A developer in early July 2026 wanted a Claude API assistant that ran code over large spreadsheets and kept its interpreter state. The shortlist came from three filters applied in order.

**Filter 1: the tool version.** REPL state persistence arrived with `code_execution_20260120`, a version of the code execution tool that was also the minimum for programmatic tool calling. As of June 18, 2026, it was available on:

- Claude Fable 5
- Claude Mythos 5
- Claude Opus 4.5 and newer
- Claude Sonnet 4.5 and newer

Models outside that list were dropped.

**Filter 2: access.** Anthropic restored access to Claude Fable 5 and Claude Mythos 5 on July 1, 2026. Claude Fable 5 had launched as open to all customers, while Claude Mythos 5 had launched for Project Glasswing participants. The developer was not a participant and removed Claude Mythos 5.

**Filter 3: fit and cost.** The developer looked closely at Claude Sonnet 5 (`claude-sonnet-5`), released June 30, 2026. It offered a 1M token context window, 128k max output tokens, and the tools and platform features of Claude Sonnet 4.6. Priority Tier was the exception, since it was not available on Claude Sonnet 5; this project did not use it.

The launch price was an introductory $2 / $10 USD per MTok (million tokens), later made standard on August 10, 2026. The developer adjusted for the model's new tokenizer, which yielded approximately 30% more tokens for the same text. A prompt previously counted at 200,000 tokens was penciled in at about 260,000, marked provisional because the increase varied with content and workload shape.